Amazon Bedrock's `bedrock-runtime` endpoint takes all Enterprise Frontier Safeguards (EFS) traffic from a platform that serves Claude to end customers. EFS holds retained prompts and responses in storage the customer controls, and each end customer who uses it has a dedicated Bedrock project. The endpoint must be the one in that project's Region, so a project created with `--region us-east-1` is served from `bedrock-runtime` in `us-east-1`. One restriction applies to routing: once a request names an end customer's project, it can't use an application inference profile.